**Q: I'm writing a client for the hosted research agent in claude-cookbooks. My understanding is that there's no separate "create session" step, and that I just post a message to a session ID. Is that right?**

That's right. The research-agent server in `claude_agent_sdk/hosting/` accepts a message on one route, resuming the session if it exists and creating it if it does not:

```
POST /sessions/{session_id}/messages
Body: {"prompt": "<user message>"}
→ 200 text/event-stream
```

The reply is a 200 response with content type `text/event-stream`, so your client reads a stream of events. Keep one limit in mind when you resume a session: the stream contains only the events of the new turn. Earlier history is not replayed in it.